A recruiting agency swapped the certificate authority (CA) on its Claude Enterprise MCP tunnel, hit trouble, and returned to the previous CA. Now a connect token has leaked, and the engineer is listing the CAs that belong on the tunnel. The abandoned CA seems irrelevant to her, though she can't confirm that the proxy on an added host ever switched back.

That doubt is enough to include it. When a team went back to the old CA and a proxy, including one on an added host, might still serve a certificate from the new one, the new CA's fingerprint goes on the list. The Owner helps with this step. The list matters because the Owner compares it with **Certificates** on the tunnel's page, and revoking a CA makes requests fail immediately on any install still using it.